The bulk assignment tool changes the role of many Claude Enterprise members at once, and it is the migration path to custom roles for organizations that haven't enabled group mappings. Open Organization settings > Members and use the Role and Group filters to select the members to migrate. Click "Update # selected," choose "Change role" under Action and "Custom" under Role, then click "Update members." Anthropic recommends starting with a pilot group of one team or department.